A solo compliance lawyer at a small manufacturer pays for no news subscriptions and wonders whether automated monitoring will work for him at all. The feed configuration template that the cold-start-interview skill writes for the regulatory-legal plugin, in Anthropic's claude-for-legal repository, treats free feeds as "always active". Each regulator gets a row:

```markdown
| Regulator | Source | URL/method |
|---|---|---|
| [name] | Federal Register API / RSS / manual | [endpoint or "manual entry"] |
```

Paid feeds appear only if configured, in a second table:

```markdown
| Service | Subscription | Alerts |
|---|---|---|
| [Paid feed provider] | [yes/no] | [alert names] |
| CourtListener | [yes/no] | [tracker names] |
```

His regulators are therefore covered through the free table. If he later subscribes to a provider, its alert names, or his CourtListener tracker names, belong in the paid table.